The head of a customer support department has to choose how to judge her new AI agents. Her draft scorecard counts only finished tickets, and her team worries about being replaced.

The 2026 State of AI Agents Report speaks to both points. It reads its survey data as suggesting that organizations are seeing AI agents elevate work rather than primarily displace it, with agents handling execution while humans focus on judgment, relationships and learning. That is the report's interpretation, drawn from respondents who said employees now spend more time on learning new skills (70%), strategic or creative work (66%) and relationship building (60%). It recommends designing deployments with that goal and measuring not just task completion rates but whether people are working on progressively higher-leverage problems. Her scorecard would add that second measure beside the ticket count.